Brooks, Warner Brothers, Robinhood and Stripe share a support vendor, according to an Anthropic case study. They deliver customer support at scale through a platform on which people and AI agents work in partnership. That support operations platform is Assembled, and its omnichannel AI agent and copilot, which depends on Claude, is called Assembled Assist.